**Padding: a step Claude performs itself**

Padding extends every image, resized or not, to the next multiple of 28 pixels along its bottom and right edges. Claude applies it automatically, so a pre-resized image should go to the Claude API without any padding of your own. A 924×1307 upload, for instance, is sent as is and becomes 924×1316 on Claude's side. The coordinate origin `(0, 0)` remains the top-left corner, because padding does not shift it.